Rystad Energy - Ask Data is a plugin listed in the Claude marketplace. It connects Claude to Rystad Energy's databases, which Rystad organizes as data cubes, so that users can extract data intelligence across all energy markets. A user asks an analytical question in plain language, and the numbers come back from Rystad's proprietary datasets, such as UCube, PowerCube and other product cubes, directly inside the Claude conversation.